An algebraist checking on her run over lunch wants to tell from the output whether more questions are about to go out or the write-up is starting.

The answer is the verdict that the `ledger.py` script prints after each plan step of `/math-proof:siege`, in the math-proof plugin for Claude Code. With DIR as the run directory and r as the round:

- `WAVE n FLOOR f` sends the round on to its wave of workers, using the query files `DIR/round{r}_q1.md` to `DIR/round{r}_q{n}.md`. The number f is the fewest queries of this wave that may come back answered or partial.
- `CONCLUDE` ends the round loop. The verdict line is recorded in `state.md` as the reason, and the run moves to the proof tail, the closing steps that produce `proof.md`.

Both verdicts copy `DIR/round{r}_summary.md` over `DIR/summary.md`.